Amara leads a mobile team and has Claude Code in VS Code propose an approach before it touches any code. She wants to watch the proposal develop, leave remarks once it is finished, and still have it in view after she turns it down. Until now she has copied each draft into a separate note.

The VS Code plan preview, the view that shows Claude's plan, was improved for this in Claude Code 2.1.47 (February 18, 2026). From that release the preview auto-updated as Claude iterated. It enabled commenting only when the plan was ready for review, so Amara waits for that point before adding remarks. When she rejected a plan, the preview stayed open so that Claude could revise it. These changes were reported for the plan preview in VS Code.